`CreateProspects` is the Zoom Auto Dialer API operation that creates prospects in batch, and it has a dedicated path ending in `/batch`. Batch updates do not use that suffix. The Zoom plugin for Claude lists the two as follows:

```
POST  /dialer/call-lists/{callListId}/prospects/batch
PATCH /dialer/call-lists/{callListId}/prospects
```

The POST is summarized as Create Prospects batch. The PATCH, summarized as Update Prospects batch, has the operation ID `UpdateProspects`.